A computer science student, Lucas, has his first web project running on his laptop and has just added a browser plugin for Claude. He is unsure whether he must learn special commands before anything happens.

The Chrome DevTools plugin from the Claude marketplace is used by asking Claude to interact with the user's running application in Chrome. The requests are ordinary sentences. The plugin's listing gives examples that suit a project with a login and a form:

- "Open my app at localhost:3000 and click the login button"
- "Take a screenshot of the homepage on a mobile viewport"
- "Check the console for errors after submitting the form"

Lucas can start his app and then adapt these prompts to his own address and pages.